`client.beta.sessions.create()` in the Python SDK starts a Claude Managed Agents session (beta) for a coordinator whose dynamic workflows are on. The call passes the coordinator's ID, an environment ID, `async_tools` and a budget, which a session with workflows should have. The budget `amount` is in cents, so `"2500"` means $25.

```python
session = client.beta.sessions.create(
    agent=orchestrator.id, environment_id=env.id, async_tools={"type": "enabled"},
    budget={"type": "limit", "max_list_cost": {"amount": "2500", "currency": "USD"}},
)
```